Repeated screenshots are not the only way for Claude to learn why a page misbehaves. Console and network logs can reveal a script error that leaves a button unresponsive, or a request that failed while a spinner is showing. Those logs need cleaning first, because the page controls their contents and secrets such as URL tokens frequently appear in them. Shorten very long entries, and redact anything credential-like that you want kept out of Claude's context. In the Claude API's browser use tool (`browser_toolset_20260801`), the optional members that return these logs are `read_console` and `read_network`.